Moving to a different customer-managed encryption key (CMEK) with Claude requires a new workspace, since the key on an existing workspace can't be swapped for another one. Anthropic refuses any attempt to attach a different key to a workspace that already holds one, and the refusal reads as follows:

```text
This workspace already has a different external key attached.
```